**Request headers on a Claude custom connector**

A request header is a fixed credential, such as an API key, attached to a custom connector (a remote MCP server added to Claude by its URL). Claude stores the credential and sends it on every request to that server. Where the **Add custom connector** dialog shows **Request headers**, open it, pick a header name, type the value exactly as the server expects to receive it, decide whether the header is **Required** or optional, and click **Add**. Request headers are available on Free, Pro, Max, Ultra, Team, and Enterprise plans.